An internal helpdesk bot logs what its ticketing tools send back, but the log can't yet tell which output belongs to which call or whether a call failed. With the MCP connector (beta), the Messages API feature that calls tools on remote Model Context Protocol servers, each output arrives in an `mcp_tool_result` content block:

```json
{
  "type": "mcp_tool_result",
  "tool_use_id": "mcptoolu_014Q35RayjACSWkSj4X2yov1",
  "is_error": false,
  "content": [
    {
      "type": "text",
      "text": "Hello"
    }
  ]
}
```

To pair output with call, match `tool_use_id` against the `id` of the `mcp_tool_use` block, which is the block that records Claude's call. The boolean `is_error` flags an error. The output itself sits in the `content` array, which holds `text` blocks. It also holds `image` blocks when the request gets images from MCP tools, a beta capability that requires the `mcp-client-2026-11-21` header.